`az ad sp create` creates Anthropic's service principal in your Entra tenant during the Azure Key Vault setup for Claude's customer-managed encryption keys (CMEK). Pass the client ID of Anthropic's application and copy the `id` field from the output:

```bash
az ad sp create --id 8635ae1a-3e5d-44e8-a4ed-e0f614466f87
```

If the command exits with an "already exists" error, retrieve the `id` this way instead:

```bash
az ad sp show --id 8635ae1a-3e5d-44e8-a4ed-e0f614466f87 --query id -o tsv
```